**Non-PDF documents uploaded to Claude**

Non-PDF documents, such as DOCX, ODT, RTF or EPUB files, are handled by text extraction when uploaded to Claude. Claude extracts only the text from them. If one of these files contains embedded images, Claude won't be able to read or interpret those images, so its work with the document is based on the extracted text.